**An empty bar at the bottom of Claude Code**

Nothing at the bottom of the Claude Code interface, despite a configured script, can have several causes. The script may print to stderr when it should print to stdout, or it may print nothing at all, which a manual run reveals. A failing script and an untrusted folder each leave the bar blank too. Missing execute permission is another possibility, and this command sets it on the status line script:

```bash
chmod +x ~/.claude/statusline.sh
```